**Do I have to write an app just to talk to my agent?**

*I'd rather not build a client for a first test of Claude Managed Agents. Can I type messages somewhere?*

The `ant` CLI has a chat view. With the agent's ID in `AGENT_ID` and the environment's ID in `ENVIRONMENT_ID`, create a session, capture its ID, and connect:

```bash
SESSION_ID=$(ant beta:sessions create --agent "$AGENT_ID" \
  --environment-id "$ENVIRONMENT_ID" --transform id --raw-output)
ant beta:sessions connect "$SESSION_ID"
```

Type your messages in the view that opens. Pressing Ctrl+C takes you out of the chat, but the session goes on running. `connect` requires an interactive terminal. Without one, send messages with `ant beta:sessions:events send` and read replies with `ant beta:sessions:events list`.